**Q: I already agreed to pay for ultrareviews this morning. Why is Claude Code asking me to confirm the billing again?**

The confirmation lasts for one conversation, not for the day or the account. Ultrareview, the research-preview cloud code review started with `/code-review ultra`, bills paid runs as usage credits, and Claude Code asks you to confirm that billing once per conversation. Further paid reviews in the same conversation don't repeat the question. As soon as you start a new conversation, for example by running `/clear`, Claude Code shows the confirmation again for the next paid review. If you cleared or started fresh since this morning, the second prompt is expected.